Re-caching 100,000 tokens on a second Claude model whose input costs $5 USD per million tokens runs to $0.625 USD in a plain retry after a refusal. The same tokens cost $0.05 USD when the retry includes a token issued by the refusal. Another model can give different figures, because cache read pricing varies by model, and the refusal and the retry's other tokens are billed normally. The drop in this illustration comes from fallback credit, a Messages API beta enabled with `fallback-credit-2026-07-01`.